**Q: I've run plenty of diligence grids. What buckets does the corporate-legal tabular-review skill's sample schema use for change of control and assignment?**

The example M&A diligence schema in the tabular-review skill (Anthropic's claude-for-legal repository) treats both as `classify` columns, meaning each cell takes one value from a fixed list. The two lists share `silent`, `consent_required` and `consent_not_unreasonably_withheld`. Change of control adds `automatic_termination` and `notice_only`, while assignment restrictions add `freely_assignable` and `assignable_to_affiliates`.

```yaml
    - id: change_of_control
      label: "Change of Control"
      type: classify
      options: [silent, consent_required, consent_not_unreasonably_withheld, automatic_termination, notice_only]
      prompt: "Does the agreement address a change of control of the target? What does it require?"
    - id: assignment
      label: "Assignment Restrictions"
      type: classify
      options: [silent, consent_required, consent_not_unreasonably_withheld, freely_assignable, assignable_to_affiliates]
      prompt: "Can the target assign this agreement? What restrictions apply?"
```